So that Claude has Cardputer domain knowledge in context, with no need to symlink anything into `~/.claude/skills/`, the skill content from the upstream `moremas/build-with-claude` repository is vendored, that is, copied in and shipped with a plugin. The plugin built this way is cwc-makers, which Anthropic offers for Claude Code to onboard users of the Code-with-Claude Makers Cardputer kit.